A bookkeeper with a long-term illness sees her specialist only briefly, and she can never remember how the weeks in between actually went. She wants something she can talk to each day that will turn those remarks into something her doctor can use.

Juno is built for that job. It is an AI health assistant for people living with chronic illness, and its voice and text agents run on Claude. A user talks to Juno by voice or by text about how they are feeling each day. Juno also draws on the medical history and biometrics (body measurements) that the person brings in. From those conversations and that data, it produces two things: symptom patterns and doctor-ready summaries. The bookkeeper would check in daily, add her history, and take the summary to her appointment.